A veteran engineer is tired of leaving the same comments on pull requests, drawn from years of knowing her team's code, and wants that knowledge applied without her. Ramp CTO Rahul Sengottuvelu described how Ramp addresses this in his Office Hours conversation with Anthropic's Boris Cherny. Ramp invested in its own code review bot, he said, and built it on Inspect, which he called Ramp's background agents API.

He described two inputs. The bot pulls from memories of things Ramp especially wants to look for. In addition, certain teams write their own skill files that look for particular things, so that they can codify the knowledge built up over the years. Sengottuvelu said these files allow people to move a little bit faster. In Ramp's arrangement, the veteran's repeated comments are the kind of knowledge a team would write into a skill file.